**Deploying managed Claude to enrolled company-owned iPhones and iPads**

To get managed Claude onto company-owned devices enrolled in Intune, an admin creates a store app entry in the Microsoft Intune admin center. The path runs from Apps to "iOS/iPadOS" under Platforms, then "+ Create" with "iOS store app" as the App type. Minimum operating system is set to iOS 18 in App Information, groups go under Assignments, and the admin reviews and creates the app. The search term used right after choosing the type is "Claude Intune", which finds Claude for Intune.